**pytest and cargo test in Claude Code cloud sessions**

Test runners that come with the pre-installed toolchains, like pytest and cargo test, work in a Claude Code cloud session without additional setup. You run them by asking Claude in your prompt, and Claude executes them in the session's VM. Two sample requests are "fix the failing tests in `tests/`" and "run pytest after each change."